**A call is waiting even though the server evaluates permissions**

Delegating permission decisions to the server in Claude Managed Agents still leaves some calls on your desk. An undecided call is held in the same way as under `always_ask`, and it moves only once your client replies with `user.tool_confirmation`. With async tools, do not count on `session.status_idle` to announce this, because that event might not be emitted and only the call needing confirmation is held. The behavior described here is the pause outcome, one of three possible under the `auto` policy.